The `tres-invoice-bill-matching` skill (TRES Finance plugin for Claude Code) tells Claude to present suggested invoices or bills for a transaction as a numbered list of at most 5, best fit first. Its stated reason is that "too many choices is worse than too few." Every row shows the confidence tier, the dollar amount, the customer or vendor name, the `invoiceNumber` or `billNumber`, the due date and the `primaryMatchFactors`, for example `amount_exact` or `contact_match`.